# Five mistaken assumptions about Linked billing

Linked billing, in beta under Claude Platform OAuth, lets an operator's back end charge Claude API requests to a customer's Claude organization through a linked user profile. These beliefs lead developers astray.

**"When we cover the cost, the customer's profile ID should be dropped."** Keep sending it in the `anthropic-user-profile-id` header. Paying for a request yourself is a matter of leaving `billing_policy` out or setting its `bill_to` to `"self"`.

**"Any operator can choose to pay."** Anthropic limits some organizations to billing customers. The Claude API turns down self-paid requests from those organizations with `linked_billing_required`.

**"Once a customer is linked, we can charge them for whatever we run."** What you bill a customer is confined to the Claude usage that they and their users cause in your product. Your product should tell customers this before they link.

**"**Your spend** stayed flat, so the request was never counted."** On your User profiles page (https://platform.claude.com/customers/user-profiles), a customer-billed request raises **Requests** and **Tokens** and is excluded from **Your spend**. If even those two counters look unchanged, wait: the page refreshes about once an hour, and a request can need a few hours to appear.

**"A single-use code must never be sent twice."** The authorization code that your back end exchanges at `auth.claude.com` works once, but resending it after a timeout does no harm. If the first attempt never arrived, a retry inside the code's 5 minutes succeeds. If it did arrive, the retry gets `invalid_grant` and alters nothing.